**Q: I've published npm servers using `mcpName` in `package.json`. What's the equivalent ownership check for a PyPI package in the MCP Registry?**

For PyPI, the check moves to the README. The MCP Registry, currently in preview, looks for an `mcp-name: $SERVER_NAME` string in the package README, which becomes the package description on PyPI. The `$SERVER_NAME` part MUST match the server name in the `server.json` of your Model Context Protocol (MCP) server.

Readers don't have to see the string, since it may be hidden in a comment:

```markdown
# Database Query MCP Server

This MCP server executes SQL queries and manages database connections.

<!-- mcp-name: io.github.username/database-query-mcp -->
```

Keep the string on its own line or inside the comment. A character stuck to the end, such as a sentence-ending period, prevents the match.